Garbled end-customer identifiers don't get through on Claude Models on Google Cloud (Google managed): a request with a malformed one is rejected with status `400`. For a request sent through an SDK client created with `AnthropicVertex`, the value to inspect is the one passed in the user profile argument. That value is the user profile ID, and the client sends it in the `anthropic-user-profile-id` header. A request that succeeds still hasn't been confirmed as matching one of your profiles.